`ZOOM_VIDEO_SDK_SECRET` appears in the macOS Video SDK reference of the partner-built Zoom plugin for Claude as a variable that is required, but on the server only. Its job is JWT signing for the Video SDK token. The value comes from Zoom Marketplace -> Video SDK app -> App Credentials, the same location given for `ZOOM_VIDEO_SDK_KEY`. The reference belongs to the plugin's Video SDK skill in the GitHub repository anthropics/knowledge-work-plugins.